Three tool names, `get_folders`, `get_themes` and `generate`, appear together on one plugin page in the Claude marketplace on claude.com. They belong to Gamma, the plugin listed for making presentations, documents, social media posts and websites with AI from within Claude. Anyone checking which tools the Gamma plugin exposes will find those three named in its listing.